Reviewing guest comments is a weekly chore for Ines, a customer experience analyst at a hotel group. The comments are held in Chattermill, and she is considering working on them through an AI agent. She cares about three things: finding out what is there, narrowing it down, and getting back into the Chattermill app afterwards. She wonders whether anything packaged for the agent addresses those topics.

The chattermill-best-practices skill does. It is included in the Chattermill plugin, a Claude marketplace listing that connects an AI agent to Chattermill customer feedback. According to the listing, the skill covers three subjects: discovery, filters and deep links back into the Chattermill app. Those line up with the three items on Ines's list.

To get the skill, Ines would use the Chattermill plugin, where it comes alongside the Chattermill MCP server. She signs in to that server with her Chattermill account.